Two ID columns got mixed up in an inventory table at a water utility, where a developer records which extensions Claude loads for each operations team in Slack. The prefixes sort them out. In the Claude Tag API (beta, for Claude Enterprise organizations), an ID starting with `capp_` names a Bundle, the object attached to Slack channels and workspaces to give Claude tools. An ID starting with `plugin_` names a plugin that a Bundle holds.

Reading a Bundle's plugins returns JSON in this shape:

```json
{
  "type": "bundle_plugins",
  "bundle_id": "capp_011CZkZjLP1cWxj5EtMmdgbq",
  "plugin_ids": ["plugin_01Hq3vX8kZcN2mB7pR4tY9wL"]
}
```

The table's Bundle column takes `bundle_id`, and each string in the `plugin_ids` array gets a row in the plugin column. The `type` field reads `bundle_plugins`. An update's response has these same three fields, holding the new list.